**The Files API with code execution as a replacement for inlining**

The Files API, used together with code execution, gives Claude API applications an alternative to inlining, which means placing a large table or artifact directly in the prompt. The file is mounted, Claude computes over it in the sandbox, and only the answer enters the context. The pairing should be skipped when there is nothing to extract or compute, because the sandbox round-trip then only adds tokens. Sandbox container time also bills hourly beyond a free allowance.